**Archived documentation and inactive channels in the MCP project**

Documentation that has been archived and channels that have been marked inactive are what a Model Context Protocol (MCP) group leaves behind when it ends. The treatment is the same whether the group was a working group led by Leads or an interest group led by Facilitators. Both steps follow from the group being retired.